`client.beta.organization.rate_limits.list` is the Python SDK call that reads organization-wide rate limits from the Claude Admin API. It accepts `model` and `group_type` arguments:

```python
client.beta.organization.rate_limits.list(model=..., group_type=...)
```

The call maps to `GET /v1/organizations/rate_limits` and to `ant beta:organization:rate-limits list` in the `ant` CLI. On API version `2026-10-21`, the response field `group_type` is gone without any error and `group.type` replaces it, although the `group_type` query parameter is unchanged.